**`client.messages.stream()` with `output_format`**

`client.messages.stream()` is the streaming helper of the Anthropic Python SDK, and it supports the same structured output types as `messages.parse()`. In version 1 it is the replacement for `messages.parse(stream=True)`, which was removed. Pass the output class (here `Order`) as `output_format=`, loop over the events, and take the parsed object from `parsed_output` on the final message. In v1 `output_format=` accepts only a type; schema dicts go in `output_config`.

```python
with client.messages.stream(..., output_format=Order) as stream:
    for event in stream:
        ...
    order = stream.get_final_message().parsed_output
```